Ask which company operates Claude for your Google Cloud project, and the answer gives you the product name. When the Claude models are run by Google inside Google Cloud's Agent Platform, the offering is Claude Models on Google Cloud (Google managed). When Anthropic is the one operating the Claude API, the offering is Claude Models on Google Cloud (Anthropic managed). These are the two ways a Google Cloud project can be used to reach Claude.